An operations coordinator at a design agency notices that a freelancer is gone from the agency's Claude organization, yet teammates can still open a project he had shared. She wants to know whether he left on his own and why the project is still reachable.

The activity feed of Anthropic's Compliance API, `GET /v1/compliance/activities`, separates the two kinds of exit. `org_user_deleted` means the user was removed from the organization, whereas `org_user_left` means the user removed themselves. A third type addresses the project: `org_user_shares_retained` is logged when a member left or was removed while projects, skills, plugins or chats they had shared were still shared, and those shares were kept. She asks the agency's developer to run this request:

```http
GET /v1/compliance/activities?activity_types[]=org_user_deleted&activity_types[]=org_user_left&activity_types[]=org_user_shares_retained
```